An internal tool written in Rust needs to call Anthropic's Admin API, and its project already lists the `anthropic` crate as a dependency. One step remains: in the beta Anthropic Rust SDK, the Admin API is among the optional parts that are turned on as Cargo features. The name to pass to Cargo for it is `admin`, so the developer runs this:

```bash
cargo add anthropic --features admin
```